**What clients may do with `notifications/elicitation/complete` (MCP SEP-1036)**

`notifications/elicitation/complete` tells an MCP client that a URL mode elicitation has finished. Clients MAY act on it by automatically retrying requests that received a URL elicitation required error, updating the user interface, or otherwise continuing the interaction. Delivery is not guaranteed, so a client must not wait for it indefinitely. If the notification never arrives, the client SHOULD offer the user a manual way to continue. Model Context Protocol proposal SEP-1036 (created 2025-07-22) sets these terms and is preserved as a historical record of the accepted design.